**Lab notebook: fixing thinking breaks one round at a time**

Setup: a research agent on the Claude API using Claude Fable 5.2, which has preserved thinking. Replayed `thinking` blocks stay valid only while the content before them is unchanged, and a drop is a block whose reasoning is lost after an edit. The project has an eval, so the repair work runs as a hill-climb through the `hillclimb` subcommand of `/claude-api`. The metric is the drop count, and each round makes a single change that is measured and then kept or reverted. The numbers below are illustrative, from 40 eval conversations.

| Round | Single change | Drop count | Broken conversations | Decision |
|---|---|---|---|---|
| Baseline | none | – | 26 | – |
| 1 | leave the per-turn reminder in history instead of stripping it | fell | 15 | keep |
| 2 | rewrite the message serializer | unchanged | 15 | revert |
| 3 | stop trimming old tool results | fell | 4 | keep |

Notes:

- We also log whether each conversation broke and at which turn. A tally of passing requests would exaggerate the damage, because one stale block fails repeatedly. The per-conversation figure is the one that confirms a fix.
- Round 2 tested for a lossy round trip through our own message types, a known cause that turned out not to apply here.
- Candidates for the last four conversations are truncation, client-side compaction and media removed by a size cap.
- Cache hits rose in rounds 1 and 3. This is the usual pattern, since most edits that invalidate thinking also restart the prompt cache.